Support for the `interleaved-thinking-2025-05-14` beta header on the Claude API covers four models, each under manual extended thinking (`type: "enabled"` with `budget_tokens`). The header enables thinking between tool calls.

- Claude Sonnet 4.6: the header works but is deprecated.
- Claude Opus 4.5: the header works; the model itself is deprecated on Anthropic-operated platforms.
- Claude Sonnet 4.5: the header works; the model is retired except on Amazon Bedrock (`bedrock-runtime`).
- Claude Haiku 4.5: the header works.

Claude Opus 4.6 is absent from this list, since only adaptive thinking interleaves on that model.